**Q: Replacing a compromised Claude Enterprise MCP tunnel and keeping my Helm `values.yaml`. Which fields change?**

Three settings need attention:

- `tunnel.id`: change it to the new tunnel's ID.
- `tunnel.domain`: change it to the new tunnel's domain.
- `tunnel.connectTokenSecret`: set it to the Kubernetes Secret that holds the new connect token.

Make these edits after the Owner creates the new tunnel and before you install.

Reuse isn't available if the old tunnel's banner said "This is a beta tunnel." That case needs a new `values.yaml`, since chart 3 refuses the values and images of the research preview's chart 2. The new install also uses new tokens and a new certificate authority (CA).